Thinking can be combined with structured outputs on Claude Mythos Preview and models numbered 5.5 or lower, and the schema doesn't constrain the thinking. The Claude API compiles a JSON schema into a grammar for structured outputs. The state of that grammar resets between sections, which keeps the thinking free of the schema. A developer using Claude Opus 5, for example, doesn't need to design the schema around what Claude writes while it thinks.